**New to this. Which Claude options can I see for a connected Slack workspace through Anthropic's Terraform provider, and can I tell where each value came from?**

The `anthropic_beta_claude_tag_slack_workspace` data source has a read-only `settings` block with six members: `enabled` (whether Claude is on), `environment_id` (an environment or a self-hosted runner pool), `guest_policy` (what Claude does in a channel while a Slack guest is in it), `instructions` (instructions for Claude), `model` (the model Claude uses) and `reply_mode` (how Claude takes part in a channel).

A second read-only block, `sources`, answers the origin question. For each setting, it gives the settings level that the value in `settings` comes from.